The Redis token storage example in the Zoom plugin's Zoom Apps security guide (anthropics/knowledge-work-plugins) uses the `ioredis` client. It saves tokens as a JSON string under the key `zoom:tokens:${zoomUserId}`. The `'EX', tokens.expires_in` arguments make the stored entry expire automatically with the token.

```javascript
const Redis = require('ioredis');
const redis = new Redis(process.env.REDIS_URL);

async function storeTokens(zoomUserId, tokens) {
  await redis.set(
    `zoom:tokens:${zoomUserId}`,
    JSON.stringify(tokens),
    'EX', tokens.expires_in // Auto-expire with token
  );
}
```